**Since Anthropic defines the text editor tool, I assume it can't reach files it shouldn't. Do I still need my own safeguards?**

Yes, you do. Anthropic defines the schema of the text editor tool (`str_replace_based_edit_tool`) in the Claude API, but the tool runs client-side and has access to your local filesystem. Security measures belong in your implementation. Build in these three:

- **Path validation.** Check the `path` in each call to prevent directory traversal, meaning a path that escapes the directory you intended to expose.
- **Permissions checks.** Confirm that the requested read or write is allowed before carrying it out.
- **Graceful error handling.** When an operation fails, return a `tool_result` with a clear message. For a missing file, that could be `"content": "Error: File not found"` with `"is_error": true`.